Priya is building a Claude agent that repairs broken links on a museum's website, and she is stuck on when it should quit. Her first version gave up after a single attempt. Her second had no stopping rule at all.

An effective agent keeps executing its tools in a loop and stops on one of three conditions:

- It reaches an iteration limit, a cap on how many rounds it may run.
- It encounters an error.
- It meets its success criteria, the conditions that define the task as finished.

Looping matters because an iterative approach allows course correction and refinement, which her one-attempt version could never do. Claude Code and Computer Use also run their tools in loops. Priya should define what a repaired link looks like, choose a maximum number of rounds, and end the run when an error occurs.